**What does a service account ID look like in the Claude API? A sample with realistic values would help.**

Anthropic's example response for List Service Accounts (`GET /v1/organizations/service_accounts`) shows an `id` that starts with `svac_`. Here are four fields from that example entry, with the others omitted:

```json
{
  "id": "svac_01SDCCSbTxrXDpWc1phhtcfK",
  "name": "ci-deploy-bot",
  "organization_role": "admin",
  "type": "service_account"
}
```

The `type` is `"service_account"`, the `name` is `"ci-deploy-bot"` and the `organization_role` is `"admin"`. These are sample values from one example account. To see your own organization's entries, call the endpoint with an OAuth access token that has the `org:admin` scope; an Admin API key won't be accepted.